`anthropic-java-foundry` is the artifact that brings Claude in Microsoft Foundry support to Anthropic's Java SDK. It is declared together with the `anthropic-java` artifact, both under the group `com.anthropic` and both at version 3.27.0. With Gradle, the declarations are:

```kotlin
implementation("com.anthropic:anthropic-java:3.27.0")
implementation("com.anthropic:anthropic-java-foundry:3.27.0")
```

Maven builds use the same coordinates. For Microsoft Entra ID authentication, the build also takes the Azure Identity library, `com.azure:azure-identity`, at the latest version on Maven Central.